Final is the status of a Model Context Protocol (MCP) Specification Enhancement Proposal (SEP) that has been finalized and whose reference implementation is complete. SEPs are MCP's primary mechanism for proposing major protocol changes. The completed reference implementation separates a Final SEP from an Accepted one, which is still waiting for it. SEP-1850, PR-Based SEP Workflow, and SEP-2575, Make MCP Stateless, are both listed as Final.